Priya tests software for a company that sells a Windows webinar tool. On her machine the record button does nothing, while it works for a colleague. Before filing a bug against the code, she wants to rule out setup problems.

The tool uses cloud recording in the Zoom Video SDK, and the Windows example in the partner-built Zoom plugin (in Anthropic's knowledge-work-plugins repository) lists three prerequisites. The session must have cloud recording enabled. The user must have recording privileges, either as the host or through granted permission. And a valid Zoom account with cloud recording quota is needed.

Priya can check these one at a time: whether her test session has cloud recording enabled, whether she joined as host or was granted permission, and whether the account is valid and has quota. If her colleague was the host and she was not, the second condition is the first to examine.